Where do the task instructions go in Anthropic's sample Claude support bot, a Python Streamlit app? They travel as the opening `user` message of the history, answered by a stored `assistant` turn that says `"Understood"`. The pair is written only if the session state holds no `"messages"` yet, and the bot receives that state on construction. The instruction text is the `config` constant `TASK_SPECIFIC_INSTRUCTIONS`, and the history is `st.session_state.messages`.

```python
if "messages" not in st.session_state:
    st.session_state.messages = [
        {"role": "user", "content": TASK_SPECIFIC_INSTRUCTIONS},
        {"role": "assistant", "content": "Understood"},
    ]

chatbot = ChatBot(st.session_state)
```